On Sunday night Mr. Okafor, a history teacher, had Claude build a review quiz on his laptop. Monday morning he is on the bus with only his phone, and he wants another look at the quiz before first period. He assumes he must dig up the original chat.

There is a more direct route. His quiz is a custom artifact, an interactive page that Claude builds from scratch for a request. When Claude builds one, it opens beside the conversation and is also saved on the Artifacts page in the sidebar. From that page it can be opened again later on the web, in the desktop app or in the mobile app.

Mr. Okafor opens the Claude mobile app, goes to the Artifacts page in the sidebar and opens the quiz from there.